A game studio's producer agrees that an animator who hit her Claude cap deserves more, and the studio's automation engineer wants one call that grants the increase, clears the request and gives him something to log.

The approve endpoint of the Claude Enterprise Admin API does all three. The API is in public beta for Enterprise organizations with usage credits enabled, and this call requires the `write:spend_limits` scope. `POST /v1/organizations/spend_limit_increase_requests/{spend_limit_increase_request_id}/approve` takes a pending request, writes a per-user spend limit at `amount` (in minor units) for the requester, and moves the request to `approved`.

```bash
curl -X POST "https://api.anthropic.com/v1/organizations/spend_limit_increase_requests/slir_01AbCdEfGhIjKlMnOpQrSt/approve" \
  -H "x-api-key: $ANTHROPIC_ADMIN_KEY" \
  -H "content-type: application/json" \
  -d '{"amount": "75000"}'
```

The response is the approved SpendLimitIncreaseRequest object with an additional `spend_limit` field, which contains the SpendLimit that was written. He can log its `spl_` ID and `amount`.